**Q: When my app quits I just kill the MCP server process right away. Any reason not to?**

A: Killing the process is meant to be the last step rather than the first. For the stdio transport of the Model Context Protocol (MCP), specification version 2026-07-28, the client SHOULD initiate shutdown in this order:

1. Close the input stream to the child process, which is the server.
2. Wait for the server to exit.
3. If it does not exit within a reasonable time, forcibly terminate it with the mechanism appropriate for the operating system.

Servers SHOULD exit promptly once their standard input closes, so a server that honors this signal exits by itself and doesn't need forced termination.